**Worked example: the secure-api-review skill**

In Anthropic's AI-native SDLC playbook (August 21, 2026), a skill is a folder holding a SKILL.md. The frontmatter says when the skill triggers, and the body says what Claude should do. A skill lives in the repo at `.claude/skills/<name>/` so that it ships with the code, or it is distributed across the organization through a plugin. The playbook's example is `.claude/skills/secure-api-review/SKILL.md`:

```
---
name: secure-api-review
description: Apply the API security standard. Use whenever creating or
  modifying an external-facing endpoint, reviewing API code, or
  generating an OpenAPI spec.
---
# Secure API review

When you create or change an API endpoint:
1. Authentication: every endpoint requires the gateway JWT;
   no anonymous routes outside /health.
2. Input validation: validate request bodies against the OpenAPI
   schema and reject unknown fields.
3. Audit: every state-changing endpoint emits an audit event with
   actor, action, entity and timestamp.
4. Data classification: fields tagged pii in the schema must never
   appear in logs or error messages.

Run scripts/check-endpoints.sh and include its output in your summary.
```

The description names three triggering tasks. The body lists four rules and ends by asking for a script's output in the summary.

Once the file exists, the playbook says to test the trigger: ask Claude for the relevant task in different ways and confirm that the skill loads each time. If the policy later changes, the skill is changed and the policy owner signs off. Engineers receive the new version automatically in their next session.

The playbook classes a skill like this one as an advisory control. It makes Claude likely to apply the policy while writing code, but nothing forces a session to comply. A policy that must always hold needs something deterministic behind it, such as a hook that blocks the action or a review pass that re-checks the policy at the PR.